A request for a summary does not always produce one, so Python code using on-demand compaction (Claude API beta `compact-2026-09-04`) needs two paths. Without a summary, the conversation carries on with its current messages and tries again once the following turn is done. With one, the list is overwritten, not extended: `history = [{"role": "assistant", "content": summary.content}]`, where `summary` is the compaction response. The test that selects the path, run before looking for the block, is `summary.stop_reason == "compaction"`.